A developer wiring a review tool to Claude Models on Google Cloud (Anthropic managed) has three things to arrange after turning on the Compliance API. The tool signs in with Google Cloud credentials. Its URL is the workspace-free base URL followed by a path such as `/v1/compliance/review/cases`. Its identity holds the permissions for the beta Safety Cases API, which extend across all workspaces and should therefore go to few callers. The role that includes these permissions is `roles/claude.admin`.